**Q: If someone tells Claude to drop the "this happened before" part from a customer 8D, what does the Claude for Manufacturing plugin have it do?**

The root-cause-capa skill tells Claude to refuse, keep the recurrence in the customer's 8D (corrective-action report), and log the request in the redaction diff, the side-by-side record of changes. The entry states: requested by, what, refused, why. A refusal that lives only in the chat is invisible to the quality owner who approves the diff and to an auditor who reads it later.

When the pack is still blocked and no diff exists yet, the skill has Claude emit a "Pending redaction log" with the same entry straight away.